**Writing the error handler for our Claude Enterprise invite call. Can I treat every 400 as "already invited" and move on?**

That would hide real failures. `POST /v1/organizations/invites` on the Admin API returns 400 in several different situations, including these:

* The email address already has a pending invite.
* The email address already belongs to a member.
* The plan draws members from a finite seat pool and no seat is free.

In the first two cases the error names the existing resource, so your handler can report which invite or member is in the way. The third case is different: the person has not been invited. Someone has to add seats through the organization's plan management, after which you retry the request.